**Answering a permission request out of band with the TypeScript Claude Agent SDK**

A host that answers tool permission requests out of band needs two things: a way to match each answer to its request, and a way to stop the SDK from replying on its own. The Claude Agent SDK for TypeScript supplied both in version 0.3.199. Returning `null` from the `canUseTool` callback suppresses the automatic control response, and the identifier for matching arrives in the callback options as `requestId`.